The reg-gap-analysis skill in Anthropic's ai-governance-legal plugin (anthropics/claude-for-legal) spells out what Claude should research about an AI regime's tiers, duties and enforcement. Risk-tier research asks how the regime distinguishes prohibited, high-risk, limited-risk and minimal tiers and what falls in each. Substantive obligations include transparency, documentation, human oversight, bias testing, registration, incident reporting and vendor flow-down. Enforcement research covers which regulator is responsible, what the penalties are, and whether any private right of action exists.